A comprehensive network diagnostic in the Zoom Probe SDK produces two kinds of output: `stats` objects that arrive during the run, and a final report. One call on a `Prober` from `@zoom/probesdk` delivers both. The stats go to the callback passed as the fourth argument, after `jsUrl`, `wasmUrl` and `config`, and the report is the value that the awaited call resolves to.

```javascript
const report = await prober.startToDiagnose(jsUrl, wasmUrl, config, (stats) => {
  statsHistory.push(stats);
});
```

Here `statsHistory` is an array declared beforehand, and the method doing the work is `startToDiagnose`.